**What else goes in the configuration after choosing the Vertex gateway format?**

*I set `gateway_api_format: vertex` for our Claude Office add-ins and entered the gateway's hostname as the URL. Our gateway knows which Google Cloud project it uses, so I left the rest blank. Is that complete?*

Two things are missing. First, for Claude for M365 in the `vertex` format, `gateway_url` must include the API-version segment, so a bare hostname isn't enough. An example value:

```
https://litellm.example.com/vertex_ai/v1
```

Second, `gcp_project_id` and `gcp_region` are both required. The add-in builds the Vertex AI request path itself, and that path contains the project and region (`/projects/{project}/locations/{region}/...`), so it needs both values even though requests go through your LLM gateway.